**`output_config` and structured outputs in the Anthropic Python SDK**

`output_config` became the place where the Anthropic Python SDK sends the message format for structured outputs in version 0.77.0, released on 2026-01-29. That version added support for Structured Outputs in the Messages API and migrated the format away from `output_format`. The feature had first reached the SDK as a beta, in version 0.73.0 on 2025-11-14. The migration ran from `output_format` to `output_config`, so `output_config` is the newer of the two names.